The MCP tunnels quickstart for Claude Platform (a research preview feature for connecting Claude to a private MCP server) uses a local Docker Compose deployment with manual credential provisioning. That combination is the shortest path for local testing. It is not the route for production: those deployments follow one of two separate guides, Deploy with Helm or Deploy with Docker Compose.